**Hey, curious about this: Claude worked in a folder with 200 files and opened maybe five. Could I get the other 195 through the Compliance API?**

You couldn't. On-device activity in a local session (a session on the user's machine) that is never sent to Anthropic is outside the Compliance API, and local files that Claude did not read are an example of that. A second exclusion removes whole sessions: local sessions for which zero data retention is in effect aren't available through the Compliance API. For the local sessions that are covered, the transcript carries user prompts, assistant responses, and tool activity.